The state that Terraform records for Anthropic's provider (`anthropics/anthropic`, currently beta) is not safe to treat as harmless bookkeeping. System prompts appear in it as plain text, and so do memory content and inline skill files. Store it in a backend that is both encrypted and access-controlled. Secrets are handled differently: they go in write-only arguments, whose names end in `_wo`.